After connecting her collector to the Claude API, Aisha, a site reliability engineer, sees an empty dashboard and can't tell whether anything was ever sent. She has been searching her load balancer logs for incoming requests.

The Claude API keeps that record on the telemetry destination itself, the object describing her registered OpenTelemetry endpoint. Under `delivery_health.traces` are the most recent results of span deliveries, in three fields. `last_error` describes the latest failed delivery and `last_error_at` gives its time; both are null until a delivery first fails. `last_success_at` is the time of the latest successful delivery and is null until one first succeeds.

```json
{
  "delivery_health": {
    "traces": {
      "last_error": null,
      "last_error_at": null,
      "last_success_at": null
    }
  }
}
```

Three nulls like these tell Aisha that no delivery has failed or succeeded so far.